**An idle conversation and an expiring cache**

Claude has called the wait tool, the async call is slow, and no request goes to the Messages API in the meantime. Should that pause run past the prompt cache's lifetime, the cached content is gone. The remedy is to act ahead of expiry by repeating the request that drew the wait call. The repeat carries `max_tokens: 0`, the setting associated with pre-warming the cache. First confirm that the request is eligible, because not all requests may use that value.